A user who finishes a math-proof siege run in which the goal was raised may find two result files and needs to know which one counts. The skill has Claude say that proof.md and its Status section take precedence. The other file is described as the earlier result in the worker's own wording, with checking that went no further than the recorded goal-change line states. That other file is result-so-far.md, and `/math-proof:siege` includes the caution in its closing reply whenever the file exists in the run directory.